Noor's manager said he had sent her the routine that makes Claude write support replies in the team's format. She sees a new entry in her list, but it looks faded, and she wonders whether the transfer failed.

Nothing failed. The entry is a shared skill, a workflow that a colleague created for Claude and gave to her on their Team or Enterprise plan. A skill shared with specific people appears in each recipient's skills list grayed out until that person enables it. The same holds for every member of a group when a skill is shared with a group, which is possible on Enterprise plans only.

Because her manager shared with her directly, the skill shows his name as the owner, and sharing created a link that opens the item for anyone it's shared with. Noor finds it in Customize > Skills and toggles it on.